The Claude 3.5 Sonnet judge in the Claude Cookbook's "Retrieval augmented generation" guide (July 2, 2024) failed a Generated Answer whenever, in the recorded run, it left out a critical piece of the reference Correct Answer. One question asked for two ways to specify API parameters. The answer described adding parameters such as `max_tokens` as extra arguments after the prompt and model, but omitted passing an API key for a specific cell with `api_key`, so the judge returned `<is_correct>false</is_correct>`.